**Two validation points for a Java structured outputs schema**

A schema built from a Java class for Claude structured outputs is checked in two places. The Claude API examines it on receiving the request, which is remote validation. The Java SDK also examines it without any request, which is local validation. The feature accepts a subset of JSON Schema, and the SDK's automatically generated schemas are meant to fit within it. The method that performs the local check on the class-derived schema is `outputConfig(Class<T>)`.